**Claude's turn came back paused, and that seemed like a handy moment to swap tools. I can insert a tool-change message anywhere in `messages`, can't I?**

No, and that spot in particular is ruled out. In the Claude Messages API, a `role: "system"` message that carries `tool_addition` blocks (which offer a tool) or `tool_removal` blocks (which withdraw one) can't directly follow a paused turn.

That restriction comes on top of another. The message is still a mid-conversation system message, so the usual placement rules for those messages bind it too. Check both before appending it.

Mid-conversation tool changes are in beta, on the same models as mid-conversation system messages, such as `claude-opus-5-6`. They require the `inline-tools-2026-09-15` or `mid-conversation-tool-changes-2026-07-01` beta header, with the first preferred if your platform accepts both.